**I've been using the Anthropic Terraform provider for a while. If I narrow a workspace's allowed inference geos to a specific list, I believe the default geo has to be on that list too. Do I have that right?**

You do. On the `anthropic_workspace` resource, `default_inference_geo` (inside `data_residency`) must be a member of `allowed_inference_geos`, the list of permitted inference geos, unless that list is `"unrestricted"`.

`default_inference_geo` is the inference geo applied when a request omits the parameter. It accepts "global" or "us", and it defaults to 'global' if omitted. So a workspace that permits only "us" needs its default set to "us" as well. Deleting `default_inference_geo` from the configuration later keeps whatever value is currently set.